A brewery's keg-tracking agent can't use its internal tools, and the developer has spent an hour reading the tool server's logs. The clue turns up in another container:

```text
tls handshake failed
```

With MCP tunnels on Claude Platform (research preview), a request passes three layers: the outbound connection to the tunnel edge, the inner TLS from Anthropic to the developer's proxy, and then routing toward the upstream MCP server. The proxy logs `tls handshake failed` when Anthropic rejects the proxy's certificate during inner TLS, the second layer.

The investigation therefore moves from the keg server to the certificate that the proxy presents. The developer verifies that it has not expired, that its Subject Alternative Name matches `*.<tunnel-domain>`, and that the CA that signed it is registered with Anthropic for this tunnel.